During long sessions in the Claude Desktop app's Code tab, a backend engineer named Sofia loses track of where her own words end and Claude's begin. She has taken to typing a row of dashes above each prompt.

A message style solves this. A Claude Code mod, which is a plugin with its own code file, can call `$.theme.set` with a `style` object to give messages their own bubbles, font, and text size. With `style` defined in the mod, the call is:

```javascript
await $.theme.set({ style })
```

Sofia should first check the Claude Code version in the Code tab, because message styles require v2.1.329 or later there. The effect is limited to the Desktop app's Code tab: the terminal, the VS Code extension, and the mobile app show messages without the style.